`srt-proxy`, also invoked as `srt proxy`, is part of Anthropic's Sandbox Runtime (srt), published in the GitHub repository anthropics/sandbox-runtime. It runs SRT's HTTP proxy on its own, with no sandboxed child process. The workload does not run under the proxy: an embedding host, the program that launches `srt-proxy`, runs the workload elsewhere, in a VM, a container or another sandbox, and points the workload's traffic at the proxy.